**Q: Pro subscribers got Claude's Integrations on launch day along with everyone else, didn't they?**

They didn't. On May 1, 2025, Anthropic made Integrations (connections between Claude and your apps and tools) and advanced Research (Claude's mode for deeper investigations that end in a report) available in beta on the Max, Team and Enterprise plans. Anthropic said then that both would soon be available on Pro. Web search had a wider rollout that day, becoming globally available on all Claude.ai paid plans. Pro access to Integrations and Research was announced in an update dated June 3, 2025.